Continuous learning is expected of every role at Anthropic, which the company attributes to how quickly the AI field moves. Once onboarding ends, employees can take programs that go deeply into what AI can and cannot do and into evidence-based ways of working on teams made up of humans and agents. Anthropic calls these always-on onboarding programs "ever-boarding."